**`programs.efs.status` came back `rejected`. Now what?**

*Asked by an on-call engineer:* Our platform serves customers under Anthropic's Enterprise Frontier Safeguards (EFS). A scheduled check shows one customer's user profile as `rejected`. How do I stop serving them under EFS?

*Answer:* Move that customer's traffic off EFS. Moving traffic is one of the ways a platform ends EFS for a customer, and it is the prescribed response to a `rejected` value in `programs.efs.status` (`Programs.Efs.Status` in the C# and Go SDKs). Anthropic can withdraw a customer's approval and then refuse their requests in a workspace with EFS on, so your check caught this sooner than failed requests would have. One exception applies: for a customer who gets zero data retention (ZDR) instead of EFS, follow the rules for stopping ZDR.